Message Batches API results on the Claude API are available for 29 days. The period is counted from the creation of the batch, which is the group of Messages API requests submitted for asynchronous processing. It does not start when processing ends. An application that needs the outputs beyond that period should retrieve them and keep its own copy while they are still available.